**File host approval: listing first, launch later**

File host approval is Anthropic's sign-off on the hosts that store a Claude connector's files, and it applies to a Connectors Directory listing. A connector that isn't listed yet has to be submitted first. Once approved, the hosts work for everyone who uses the connector and has file transfers, not just for the developer. For that reason, the MCP server should show its file tools only to test accounts until launch. File transfers use an experimental MCP extension.